Anthropic can read a customer's review responses in an Enterprise Frontier Safeguards (EFS) bucket but has no role that creates, alters or removes them. Reading works only when the response uses the bucket's default encryption rather than another KMS key. For the customer's users to submit a response, their IAM policies must allow `kms:GenerateDataKey` and `kms:Decrypt` on the bucket's key and `s3:PutObject` on `review-responses/*`.